Uniform 400s across every call, whatever the prompt or parameters, can point to the organization's retention setting. Claude Mythos 5/5.1/5.2 and Claude Fable 5/5.1/5.2 reject all Claude API requests from an organization on zero data retention (ZDR) or with retention under 30 days. Claude Opus 5.6 behaves the same way except for authorized organizations. Unless the user decides to turn retention on, the requests should go to a model that has no such requirement, for example Claude Opus 5.5, whose ID is `claude-opus-5-5`.